A back-office engineer asks how many calls it takes to create four exchange accounts in Tres Finance, and how he would learn that one failed. The tres-wallets-upload skill in the TRES Finance plugin for Claude Code uses one TRES MCP mutation in step EX-6, processing all queued accounts in a single batch call where possible:

```graphql
mutation UpdateBatchInternalAccounts($internalAccounts: [InternalAccountInput]) {
  updateBatchInternalAccounts(internalAccounts: $internalAccounts) {
    internalAccounts {
      id
      name
      identifier
      parentPlatform
      status
    }
    validationResults {
      iaIdentifier
      validationResult {
        issueType
        errorMessage
      }
    }
  }
}
```

The response has two parts. `internalAccounts` gives each account's id, name, identifier, parentPlatform and status. `validationResults` gives an `iaIdentifier` together with an `issueType` and `errorMessage`. The skill tells Claude to show success or failure per account, surface the issue type and error message for failures, and offer to retry failed accounts.